**Worked Example: A Narrow Research Agent on Claude Managed Agents**

Suppose an agent on Claude Managed Agents, Anthropic's hosted agent harness, should read pages from one site and deliver a spreadsheet.

**Tools.** The prebuilt toolset has every tool on by default. Removing one would take an entry like `configs:[{"name":"web_fetch","enabled":false}]`, but this agent needs few tools, so it uses an allow-list: turn the default off, then enable tools individually.

```json
{
  "type": "agent_toolset_20260401",
  "default_config": {"enabled": false},
  "configs": [
    {"name": "bash", "enabled": true},
    {"name": "read", "enabled": true},
    {"name": "write", "enabled": true},
    {"name": "web_fetch", "enabled": true, "allowed_domains": ["example.com"]}
  ]
}
```

**Web reach.** The `allowed_domains` list admits `example.com` and its subdomains, and a fetch elsewhere returns the error result `url_not_allowed`. An entry may use `blocked_domains` instead, but not both, and a list holds 1–64 plain hostnames. Had `web_search` been enabled, it would need its own list, would drop disallowed results, and could take `user_location`; `web_fetch` can take `max_content_tokens`. Environment networking and the Console's org-level web settings have no effect on either tool.

**Skill.** A skill is on-demand, filesystem-based expertise. One `skills[]` entry adds Anthropic's spreadsheet skill:

```json
{"type": "anthropic", "skill_id": "xlsx"}
```

With `version` omitted it resolves to `latest`. The `docx`, `pptx` and `pdf` skills stay off: a session can hold 500 skills, but more skills slow sandbox start.

**Grading.** The task is sent as an outcome, meaning graded work, with a markdown rubric listing one explicit check per criterion. For repeated runs, upload the rubric once through the Files API and cite it as `{"type":"file","file_id":"…"}`; inline text uses `{"type":"text","content":"…"}`. An automatically provisioned grader, working in a separate context window isolated from the agent's choices, returns a pass/fail explanation that feeds the next iteration.